# Troubleshooting: errors from Update Federation Rule (Claude API)

These entries cover failures of `POST /v1/organizations/federation_rules/{federation_rule_id}`, the Claude API call that partially updates a workload identity federation rule.

**400 after pointing the rule at a service account or workspace.** Every service account and workspace that the request references must exist in your organization. An invalid reference is rejected, so compare the IDs you sent with the ones your organization actually has.

**400 on a rule that was archived.** An archived federation rule cannot be updated at all. Create a new rule instead.

**400 when the body contains `attributes`.** This field is intended to replace a map of CEL expressions in the form `{name: expr}` that extract named values from claims, with null clearing them. It is not yet supported, and the API rejects any non-empty value. Remove the entries from your request.

**400 when the body contains `workspace_id`.** The parameter swaps a rule's single workspace enablement for another and removes the previous one. It is refused once the rule is enabled for more than one workspace. For such rules, use the `/federation_rules/{federation_rule_id}/workspaces` sub-resource.

**409 after setting `name`.** Another rule in the organization already uses that slug. Names must be unique within the organization, so pick a different one, using 1 to 255 lowercase letters, digits or hyphens.

**403 with an error code in the body.** The endpoint can answer with HTTP 403 and set `error.details.error_code` to `sandbox_egress_restricted`. Read that field in the response body to identify this case.

The general HTTP errors that any Claude API method can return also apply to this endpoint.